One company runs two Claude products: a slogan generator that calls the Messages API and a research agent on Claude Managed Agents. The company has zero data retention with Anthropic, and an engineer assumes that this rules out reading prompts in traces.

It doesn't. OpenTelemetry tracing's Full content mode, which adds model prompts and responses to spans (the steps of a trace), works with zero data retention. For the slogan generator's Messages API requests, the Claude API holds the exported content only in memory until it delivers it to the destination. After that, the observability platform stores the content under its own access and retention settings, which the company should check against its requirements.

The research agent is a different case. Claude Managed Agents isn't eligible for zero data retention, and turning on OpenTelemetry leaves its data retention as it was.